# Scenario: a deep-dive comparison after lost deals

Imagine a team that has lost several deals to one rival and wants to know why. The `competitive-brief` skill in Anthropic's product-management plugin, from the knowledge-work-plugins repository, provides interview questions and a feature comparison method that the team can use together.

First come the loss interviews. Following the skill's questions, the team asks each prospect what problem they were trying to solve, what they ended up choosing and why, where the team's product fell short, what the team could have done differently, and whether they would reconsider in the future and under what conditions.

Customers from won deals get a different set. They are asked about the problem they were solving, the alternatives they evaluated (an answer that reveals the competitive set), their reason for choosing this product over the alternatives, what almost made them pick someone else, and what the team would need to lose for them to reconsider.

The team then turns to the feature comparison matrix, which the skill builds in three steps. Features are grouped into capability areas, meaning the functional categories buyers use when evaluating, not the company's internal architecture. Specific capabilities are listed under each area. Each competitor is then rated on a consistent scale. In the skill's template, the columns are Capability Area, Our Product and one per competitor; features sit as rows beneath their area, and the sample cells hold ratings such as Strong, Adequate, Weak or Absent.

Since this is a deep dive, the team can use the skill's detailed 0 to 5 scale. A 5 is best-in-class and defines the standard others aspire to. A 4 is strong, fully-featured and well executed, and a 3 is adequate, meeting basic needs without differentiation. A 2 is limited, with significant gaps; a 1 is minimal, barely functional or in early beta; and a 0 is absent.